**Q: Roughly one turn in ten stalls in our app while somebody grabs coffee or whatever. How do the prompt cache options rank for that on the Claude Fable models?**

Anthropic tested that exact share, 10% of turns paused, on a 20-issue triage job. The order was identical on Claude Fable 5.1 and Claude Fable 5.2:

1. The 5-minute cache with keep-alive requests (the unchanged prefix resent with `max_tokens: 0` every 4 minutes) was cheapest, at $2.36 USD per session on Claude Fable 5.1 and $2.29 USD on Claude Fable 5.2.
2. The 1-hour cache was second, at $2.96 USD and $2.82 USD.
3. The 5-minute cache left alone was the most expensive, at $4.50 USD and $4.16 USD.